**Q: What do the colors mean in a financial model built under Anthropic's xlsx skill?**

Four text colors and one fill each mark a kind of cell. In Anthropic's xlsx skill, blue text (`0,0,255`) is for hardcoded inputs and scenario levers, and black text is for formulas. Green (`0,128,0`) marks links to another sheet, while red (`255,0,0`) marks links to another file. A yellow fill (`255,255,0`) highlights key assumptions and cells that the user should fill in.

This color code is a default for financial models. It applies unless the user says otherwise or the existing file already does something else.